**Q: Sonnet and Opus both get pitched for coding and enterprise work. How do I split jobs between Claude Sonnet 5.6 and Claude Opus 5.6?**

Split them by scope. Claude Sonnet 5.6 offers speed and capability for well-scoped coding, agent, and enterprise workloads. Claude Opus 5.6 is the starting point for complex agentic coding and enterprise work.

| Start with | Example use cases |
| --- | --- |
| Claude Sonnet 5.6 | Bug fixes, targeted code generation, data analysis, content creation, visual understanding, agentic tool use |
| Claude Opus 5.6 | Multihour autonomous coding agents, large-scale refactoring, complex systems engineering, vision-heavy workflows, computer use |

Fixing one failing function points to Sonnet 5.6, while an agent that works on its own for hours points to Opus 5.6. Both columns include agent and vision work, so the deciding factor is complexity.